**Handoff note: what an agent developer needs from the tunnel operator**

Our MCP tunnel stack is now running. MCP tunnels are a research-preview Claude Platform feature that routes traffic to MCP servers in a private network. You can attach those servers to an agent while creating a Claude Managed Agents session, or call them from the Messages API. This note covers the session route in the Claude Console.

**What I am giving you**

- The workspace that holds the tunnel, and the tunnel's name.
- The tunnel domain, in the form `abcd1234.tunnel.anthropic.com`. You can confirm it on the tunnel's detail page, where **Connection** lists the domain and token and **Certificates** lists the CAs.
- The subdomain that our proxy's `routes` map sends to your server (`wiki`). Proxy routes are subdomains of the tunnel domain.
- The path that the server expects (`mcp`).

**Where each item goes**

Open `platform.claude.com/sessions`, pick the workspace in the sidebar, and click **Create session**. In the **Agent** dropdown, select **Create new agent** and name it. An existing agent will not work here, since this dialog box adds MCP servers to new agents only.

Under **MCP servers**, click **MCP server** and open **Select a server**. Tunnels sit at the top of that list. The list includes a tunnel only when it belongs to the selected workspace and has an active CA certificate, so check both conditions if ours is absent.

Type `wiki` into **Subdomain** and `mcp` into **Path**. The **Resolves to** line combines them with the domain and should read like this:

```text
https://wiki.abcd1234.tunnel.anthropic.com/mcp
```